**I'm rusty on cron. How would I get a 9am daily summary and a Monday morning report running in the email-agent demo?**

Create a `CronScheduler`, the class that triggers time-based listeners in the Claude Agent SDK email-agent demo, and initialize it with your `ListenersManager` instance and a list of schedules in TypeScript:

```typescript
const scheduler = new CronScheduler();
await scheduler.initialize(listenersManager, [
  { listenerId: "daily_summary", cron: "0 9 * * *" },  // 9am daily
  { listenerId: "weekly_report", cron: "0 9 * * 1" }   // 9am Mondays
]);
```

The expression `0 9 * * *` means 9am every day, and `0 9 * * 1` means 9am on Mondays. Each `listenerId` must belong to an existing listener whose `config.event` is `"scheduled_time"`, or the scheduler won't create a job for it.